An attacker does not have to adopt frontier AI tools to gain speed, by Anthropic's account. Waiting for defenders to release patches and then reverse-engineering them into exploits is enough to move faster, and adopting the tools directly is the other path. On the defending side, those who adopt the tools find bugs and fix them more quickly. Anthropic describes this two-sided acceleration in its guide "Zero Trust for AI agents."